**Ten seconds after a customer disconnects**

Claude API requests billed to a customer can keep succeeding briefly once the link is gone; refusals usually arrive within about 10 seconds. That timing assumes the app hasn't been deleted and the ended link wasn't replaced by a new one. A call that still carries the old connection's access token may fail with `401 authentication_error`. The standard refusal in the Linked billing beta on Claude Platform is `user_profile_billing_not_authorized`.